Before a Zoom Phone integration loads any Smart Embed interface, two things come first in the lifecycle given by the partner-built Zoom plugin for Claude, which is hosted in the anthropics/knowledge-work-plugins GitHub repository. The account needs Zoom Phone, and SMS may be enabled too, though that part is optional. Then an OAuth app is installed and scoped for whichever Phone operations are required. The plugin's phone skill labels the first of these steps Provision and the second Authorize.